**Q: I saw something called Telnyx AI in the Claude marketplace. What is it for?**

Telnyx AI is a plugin listed in the Claude marketplace on claude.com, and its purpose is troubleshooting. According to its listing, it covers four areas of Telnyx: messaging, numbers, voice events and AI Assistants. The help comes as ten offline guides. The listing also says the plugin compares sample configurations and interprets results of three kinds: delivery, routing and indexing. Skills named on the listing include `assistant-diff`, `conversation-quality`, `embedding-status`, `telnyx-messaging`, `telnyx-numbers` and `telnyx-porting-in`.